**Q: One of my columns holds a list of values, and I need to break it apart. What's the function for that called?**

The operation is called flattening an array, and its function name changes by dialect. Anthropic's data-context-extractor skill, in the knowledge-work-plugins repository, gives these in its SQL dialect reference:

```
BigQuery, PostgreSQL   UNNEST(array_column)
Snowflake              FLATTEN(array_column)
Databricks/Spark SQL   EXPLODE(array_column)
```

After `FLATTEN` in Snowflake, you access the elements with `value`. Two dialects come with caveats. Redshift is grouped with PostgreSQL, but its array support is limited, so `UNNEST` is attributed to PostgreSQL specifically. MySQL has limited native array support, and arrays there are often stored as JSON.